Running an older or beta model in Anthropic's computer-use-best-practices demo (anthropics/claude-quickstarts) raises a question when its ID is absent from the built-in enum behind `--model`. The answer is to list the ID in `extra_models`, which is `()` until someone fills it. A separate need, watching token counts and prompt-cache efficiency turn by turn, is met by a line of this form in the terminal:

```
[usage] in=… cache_read=… out=… | cache_eff=…% | 12.3s
```

That output comes from `print_usage`, which is on (`true`) by default.